**Pausing an agent deployment from the shell**

With a deployment ID in `$DEPLOYMENT_ID` and a Claude API key in `$ANTHROPIC_API_KEY`, one curl command pauses a Claude Managed Agents (beta) deployment. No JSON is sent, and the `Content-Length: 0` header marks the body as empty.

```bash
curl https://api.anthropic.com/v1/deployments/$DEPLOYMENT_ID/pause \
    -X POST \
    -H 'Content-Length: 0' \
    -H 'anthropic-version: 2026-10-21' \
    -H 'anthropic-beta: managed-agents-2026-04-01' \
    -H "Authorization: Bearer $ANTHROPIC_API_KEY"
```

The endpoint that this command reaches is Pause Deployment.